After complaints about unprompted replies, an administrator named Sven hunts for one company-wide switch that makes Claude speak in Slack only when tagged.

Claude Tag, Claude working in Slack channels, has no organization-wide mention-only setting; the choice is per channel. `How Claude participates` can be set to `Only when @-mentioned` in three ways: on the channel's General tab in Organization settings, on the channel's Configure page, or by telling Claude Tag in the channel. Once set, it holds for everyone in that channel.

Sven's company has `Channel member edits` set to `Block`, so neither of the last two routes works for channel members. A channel manager, a member assigned to manage that channel, can still use the Configure page, and the General tab in Organization settings remains available as the admin route.